Leftover credentials can stop the Claude Code command-line tool before a user reaches the Claude for Government gateway sign-in (early access). The culprits are a stored Claude Console key, an `apiKeyHelper` entry in the user's settings, and the environment variables `ANTHROPIC_AUTH_TOKEN` and `ANTHROPIC_API_KEY`. Clearing the problem means deleting the variable or entry, or running `claude auth logout` in a terminal, and then launching `claude` to sign in. Claude Code signals this condition by exiting with `Administrator policy requires a Cloud gateway sign-in on this machine`.